Research and the Google Workspace integration are two Claude capabilities that Anthropic presents together in an on-demand Claude for Work webinar. According to the webinar page, they let Claude search across a user's Google mail, calendar and documents, and across the web as well. The stated result is answers that are "comprehensive, well-cited." Anthropic's Applied AI team demonstrates this searching during the session.